**Q: I went through every single lesson in my Claude Academy course, start to finish, and there's no badge. Isn't finishing the lessons what earns it?**

Finishing the lessons isn't the trigger. A Claude Academy completion badge is earned by passing the course's quizzes, which means each lesson quiz and, if the course includes one, the final assessment too. Someone who has read every lesson but skipped or failed one quiz doesn't have the badge yet.

Open the course page and look for a quiz that you haven't passed. As soon as you pass the last required one, Academy issues the badge immediately.